**Q: In the claude-for-manufacturing quality register, a null `escape_clock` means no bad parts got out to a customer, right?**

Not necessarily. In the quality register record, `escape_clock` holds the `notification_deadline` from the nonconformance report (NCR) as a timestamp with zone, and it can be null for two different reasons. One is that there was no escape. The other is that the contractual window is unknown. The required boolean `escape_clock_unknown` separates the two cases: it is true when parts reached a customer and no window could be computed. `ncr-writeup` writes both fields. A row with a computed deadline reads:

```yaml
escape_clock: 2026-08-14T09:20:00-04:00
escape_clock_unknown: false
```